**Non-interactive `-p` runs and repeated blocks**

A non-interactive `-p` run of Claude Code in auto mode treats repeated classifier blocks differently when it has no permission host. Auto mode normally pauses after 3 blocks in a row or 20 in total, but in such a run Claude keeps working past the threshold. A blocked action from the main conversation then runs only if a `PermissionRequest` hook allows it. With the `permissions.denyInsteadOfPrompting` setting on, the turn ends after 20 consecutive blocked or refused calls.